Ravi, an architect at a small studio, has just released his drawing-schedule routine for the whole firm to use in Claude. The studio has no approval step, yet the colleague at the next desk searches right away and finds nothing.

Ravi published a skill, a workflow he created for Claude, using "Publish to org" on the studio's Team plan; Enterprise plans have the same option. When an organization doesn't require review, the skill is published to the organization's library and is available for everyone in the organization to install.

A short delay can still occur. If the organization has security scanning turned on, as Ravi's studio does, the skill isn't listed for others until it passes the scan. The scan usually takes a few minutes, so his colleague should look again shortly.